Prompt caching, the Claude feature that caches frequently used context between API calls, is recommended by Anthropic for conversational agents and for coding assistants. In conversational agents it reduces cost and latency over extended conversations, particularly ones with long instructions or uploaded documents. In coding assistants it is meant to improve autocomplete and codebase Q&A by keeping a summarized version of the codebase in the prompt.